An engineer on a code review bot built with the Claude API wants reviews to arrive sooner, but a quicker bot that catches fewer bugs would be useless to her. The project already has an eval, a scored test of review quality. In the `/claude-api latency-optimize` workflow, the question "How much can quality drop?" defaults to "No drop", which is the setting she needs.

Under "No drop", the workflow tests every change that fits. It keeps only those that score at least as well as today's setup on her eval, allowing for normal run-to-run noise, so ordinary variation between runs is taken into account in the comparison. To use it, she accepts the option labeled "(Default)" when the restriction questions appear. The alternative, "Allow a quality drop", would also keep faster changes that score lower.